A market-research firm needs profiles of two hundred coffee suppliers merged into one report. Its developer is drafting a custom dispatcher that would start a separate agent per supplier and stitch the answers together.

Multiagent orchestration in Claude Managed Agents lets the agent of a session do the delegating. That agent can hand work to other agents, either as subagents or in workflows, and it can consult an advisor model.

The supplier job fits dynamic workflows, a part of multiagent orchestration. A dynamic workflow is a program that an agent writes in order to run many agents in the background and combine their results. The program's author is the agent, so the fan-out across suppliers and the merge into one report can both live in code that the firm's developer doesn't write.